`with()` and the setters in v1 of the Claude API PHP SDK (API version `2026-10-21`) accept the same input as before: an enum case or that case's value. What differs is storage, because v1 keeps the value of a case you pass, which is what the property types already declared. The JSON that the SDK sends to the API is identical, and objects the SDK builds from a response do not change. The exception to watch is a read-back property compared with a case, which is now false without an error.